Employees at a furniture manufacturer sign in at `claude.ai`, where the company manages its Claude Enterprise organization. A developer there is building an internal admin tool and has found a guide written for `platform.claude.com`.

That guide describes the other kind of organization. The right credential depends on where the organization is managed:

| Organization | Credential | Reach |
| --- | --- | --- |
| Claude Enterprise (`claude.ai`) | Enterprise Admin API key | What its scopes allow |
| Claude Console (`platform.claude.com`) | Console Admin API key, or a token with the `org:admin` scope | The whole organization |

The manufacturer's tool therefore uses an Enterprise Admin API key. Its scopes set the limit on what the tool can do, so the developer should confirm that they cover every task the tool performs. The two Console credentials are for Claude Console organizations.